When an API key should be taken out of service, the Claude Admin API deactivates it by setting its status to `inactive`. The same request can also give the key a different name, so one call handles both changes. From Python, pass the `apikey_...` ID along with the `status` and `name` keywords to `client.organization.api_keys.update`.

```python
client = anthropic.Anthropic()

api_key = client.organization.api_keys.update(
    "apikey_01Rj2N8SVvo6BePZj99NhmiT",
    status="inactive",
    name="New Key Name",
)
print(api_key.name, api_key.status)
```